# Side by side: `actor.groups` and `source` as policy inputs in Inference hooks

An AI security server for Inference hooks, available only to Claude Enterprise organizations, can vary its rules by who is asking or by where the request came from. The two inputs fail in different ways.

| | `actor.groups` | `source` |
| --- | --- | --- |
| Describes | The groups the user is in | The Claude product (`application`) and the kind of app it is used in (`client`) |
| Shape | A list of objects, each with a `name` | An object with two fields |
| Example | `[{ "name": "Finance" }]` | `{"application": "claude-code", "client": "cli"}` |
| Origin | Groups created in claude.ai or provisioned by your identity provider | Can depend on the app's own report, which Anthropic doesn't verify |
| Main hazard | Names are neither unique nor permanent | Advisory metadata, not a trust boundary |

**Working with groups.** A rule keyed on a name applies to every group that has the name, and it stops applying when a group is renamed. An empty list means the user is in no groups. A null or absent value means the groups are unknown, which must not be read as empty and needs its own default policy.

**Working with source.** One product can show up with different clients: Claude Code might come from a command-line tool on one request and a desktop app on another. A rule about the product therefore reads `application`, and a rule about the app type reads `client`. Either is fine for routing, but a security-critical decision should never depend on these fields alone.